For a budget to make work cheaper, the model doing the work has to see it and adjust its pace. A ceiling that simply cuts spending off bounds the loss but leaves the cost of each task where it was. On Claude Platform, the ceilings are the Managed Agents session budget and the workspace spend limit. The control that Claude sees and paces itself against is the task budget, a beta Claude API feature that needs streaming and is missing from some current models.